The jq error "control characters … not allowed" appears on Claude Managed Agents responses because the response embeds the agent's `system` prompt with literal newlines. The launch-your-agent skill's fix is to drop jq and parse with `python3` and `json.JSONDecoder(strict=False)`. This example from the skill reads a response saved to `/tmp/resp.json` and prints its id:

```bash
python3 -c "import json,sys; d=json.JSONDecoder(strict=False).decode(open('/tmp/resp.json').read()); print(d['id'])"
```